An investigator on a manufacturer's security team has to reconstruct what an employee shared with Claude last month, in both the browser and the desktop app. She also suspects staff are using AI tools nobody approved.

Concentric AI Semantic DLP (data loss prevention) covers both concerns. It gives organizations visibility into the AI tools employees use, including shadow AI, meaning tools adopted without approval. Through its integration with the Claude Compliance API, it captures every prompt, response and attachment, including historical activity across Claude's browser and desktop apps, to strengthen governance, accelerate investigations and demonstrate compliance.

This relies on conversation content, which the Compliance API provides for Claude Enterprise but not for Claude Platform. The Primary Owner enables the API from Organization settings > API, an access key is created, and the instance is connected to Concentric AI.